**Handing a key to a three-day hackathon team. Will Anthropic warn me before it lapses?**

Don't count on an email for a key that short-lived. When key expiration launched on July 8, 2026, Anthropic's advance email to the key's creator applied to keys with a lifetime of at least 7 days.

Setting the limit itself is simple. The expiration is chosen at creation time in the Claude Console, on the API keys page (platform.claude.com/settings/keys) for regular keys or the Admin keys page (platform.claude.com/settings/admin-keys) for Admin API keys. The choices were a preset, a custom duration, or **Never**. Keys that existed before the launch were unaffected, so create a fresh key for the hackathon team with the duration you want.